Asking for narrow permissions doesn't guarantee narrow permissions when Claude Tag exchanges a signed JSON Web Token for an access token. The requested permissions are written only into the token's claims. A service that ignores that claim may hand back an access token that grants extra access, or one that grants too little. The setting behind this is the optional `scope` field of an `oauth2_jwt_bearer` Bundle credential in the beta Claude Tag API, available to Claude Enterprise organizations only.